An archivist at a regional museum has a pile of object descriptions to rewrite with the Claude API. He wants to submit them as one group, see which groups he has already sent, and remove an old trial run.

The Claude Message Batches API covers each of these with its own endpoint:

```
POST   /v1/messages/batches
GET    /v1/messages/batches
DELETE /v1/messages/batches/{message_batch_id}
```

The `POST` call sends a batch of Message creation requests, so his descriptions go in together as a Message Batch. The `GET` call on the same path lists all Message Batches within a Workspace, and the most recently created ones come first, which puts his newest submission at the top. To remove the trial run, he calls `DELETE` with that batch's ID in place of `{message_batch_id}`.